Linking a customer to your app on Claude Platform hands you two things: the customer's OAuth tokens and an ID. Both arrive in the result of the code exchange that you perform during linking. The ID points to a record that joins the Claude organization of the customer with one of the user profiles on your side. Linked billing, which is in beta as part of Claude Platform OAuth, calls this record a connection and its identifier the connection ID.